Linking and parentage have opposite effects on activity recording. Eligible organizations linked to your Verification Portal profile are included along with your own, and an organization you link later can be included too. A Claude Console organization's parent organization, and that parent's other organizations, aren't pulled in through that relationship. The recorder in question is the Compliance API, which turns on when you accept the terms of the beta Enterprise Frontier Safeguards on Claude Models on Google Cloud (Anthropic managed).